`build-zoom-meeting-sdk-app`, the Meeting SDK reference skill in the Zoom plugin of anthropics/knowledge-work-plugins, lists three prerequisites for working with the Zoom Meeting SDK. The first is a Zoom app with Meeting SDK credentials. The second is an SDK Key and Secret from Marketplace. The third is a development environment for the target platform, which may be Web, Android, iOS, macOS, Unreal, Electron, Linux or Windows.